A platform engineer was debugging a shell script that Claude Code had launched. He dumped the script's environment and found a variable named `AI_AGENT` that appeared nowhere in his shell profile. He suspected a stray dotfile and started searching for it.

The variable came from Claude Code itself. Starting with version 2.1.120 (April 28, 2026), Claude Code set the `AI_AGENT` environment variable for subprocesses, the child processes that it starts. The purpose was attribution: with the variable present, the `gh` command-line tool could attribute its traffic to Claude Code.

The engineer can stop hunting through his dotfiles. If he wants to match the variable's appearance to an upgrade, `claude --version` shows whether his installation has reached 2.1.120, the release that began setting it.